**What Claude Approvals charges for**

Claude Approvals is the Claude Ship agent, in public beta on Team and Enterprise plans, that checks GitHub pull requests against an approval policy the team writes in `.claude/approvals.yml`. It bills for two things: runs of classifiers, which policy rules can name (`claude/code_review` is one), and any Code Reviews the policy asks for. Billing is on token usage through the organization's usage credits. Observe mode, in which the check reports what the policy would decide, is billed too.